**Skipping hand-written code for content-block positions**

Text fragments in a Claude Managed Agents (beta) live preview arrive one `event_delta` at a time, each tagged with the position of the content block it belongs to. Applications do not have to sort fragments by that `index` field (`Index` for C# and Go developers) on their own. Any SDK with event-delta support provides a utility that does this while a preview is assembled from `event_start` and `event_delta` events: the accumulator helper. Code that needs custom bookkeeping can still use a manual map keyed by `(event_id, index)` in any language.